Text resuming at index 2 after a block closed at index 0 raises the question of what used index 1. In an example Claude API stream with the server-side fallback beta, where another model takes over a refused request mid-response, the interrupted block stops at `"index":0` and the new, empty `text` block starts at `"index":2`. The number between them belongs to the handover marker, which opens and closes at `"index":1` as a separate content block: the `fallback` block.